While reading the map from the second phase of an audit, a backend developer named Yusuf spots a file parser that runs before login, which nobody on his team intended. He asks whether such a discovery feeds back into any fix. In the attack-surface-analysis pipeline of the Claude Security plugin for Claude Code, the two stages compose. Stage 2 builds a configuration-independent map of code reachable early, for example before authentication. Stage 1, Default Attack Surface Reduction, designs gates, which are patches that restrict access to code without changing default behavior. Stage 2 marks its unintended-early findings as candidates for gating in stage 1 when two conditions hold: the code is reachable in the default configuration, and default functionality does not use it. Yusuf's parser is marked only if it meets both conditions.